**Q: I keep seeing "data-context-extractor" in Anthropic's knowledge-work-plugins repo. What is it actually for?**

It is a meta-skill, meaning a skill whose output is another skill. It ships in the Data Analyst plugin in the anthropics/knowledge-work-plugins GitHub repository, and its job is to draw company-specific "tribal knowledge" out of analysts and turn it into a data analysis skill tailored to that company. The intended users are data analysts who want Claude to understand their own data warehouse, the terminology their colleagues use, how their metrics are defined and which query patterns come up regularly. It can either generate such a skill for the first time or improve one that already exists.